**Briefing for new team members: the Claude model names you will see in our code**

Every Messages API request on the Claude API carries a `model` value, so the first thing to learn is which ID means what.

Four models cover new work:

- `claude-opus-5-6` is Claude Opus 5.6. It is the recommended default for most work, and that includes complex agentic coding.
- `claude-fable-5-2` is Claude Fable 5.2, the step up from that default. It is meant for the hardest long-running agentic and research tasks, and its pricing is 2x that of Claude Opus 5.6.
- `claude-sonnet-5-6` is Claude Sonnet 5.6, for tasks that need speed and intelligence together.
- `claude-haiku-5-5` is Claude Haiku 5.5, for fast, cost-effective tasks.

Three more IDs belong to the previous model in a family. They are `claude-opus-5-5` for Claude Opus 5.5, `claude-sonnet-5-5` for Claude Sonnet 5.5, and `claude-haiku-4-5-20251001` for Claude Haiku 4.5. Version numbers don't line up across families: 5.5 is the previous Opus and the previous Sonnet, but it is the newer Haiku.

Two of these seven models come with a data condition. Claude Opus 5.6 and Claude Fable 5.2 require 30-day data retention, while Claude Sonnet 5.6, Claude Haiku 5.5, Claude Opus 5.5, Claude Sonnet 5.5 and Claude Haiku 4.5 don't. Some organizations qualify to run the two with zero data retention (ZDR) instead. Anyone who works under a ZDR arrangement, or who reaches Claude through a cloud platform, should read the model-specific data retention requirements before picking either model. When a configuration falls short of those requirements, the Claude API answers with a 400 error.